An engineer at a freight-tracking company inherited several agents whose sandbox scripts call Claude with assorted keys. She wants an ordered cleanup plan rather than fixing errors one at a time.

Claude Managed Agents (beta) has a six-step migration for code in `limited` cloud sandboxes, where the Claude API rejects some calls:

1. Find the keys and the code that uses them.
2. Check which organization owns each key.
3. List the calls to move.
4. Move those calls out of the sandbox.
5. Remove each API key owned by another organization from the places searched in step 1.
6. Repeat the search from step 1.

"Another organization" means one other than the organization that runs the session, with trusted organizations treated as an exception. In the last step, she confirms two things: no sandbox code makes a call from her list, and no other organization's API key remains.